**Sparse credential events and sparse plugin lists can share one cause**

Two symptoms in the Activity Feed can come from the same condition. In the first, Claude Tag credential or rule events show IDs while `hosts`, `methods`, `updated_fields`, and similar fields hold nothing. In the second, a Bundle event sets `plugin_ids_incomplete` to `true` and may list no added or removed plugins at all. Both occur when the organization uses a customer-managed encryption key or when the check for one couldn't be made. Claude Enterprise organizations are the only ones with the Claude Tag API, which is a beta.